Earlier reasoning stays valid on the Claude API as long as the conversation ahead of each replayed `thinking` block is left as it was. An agent whose tools change over time can respect that by freezing `tools` and recording each addition, redefinition or withdrawal as a new `role: "system"` message at the end. This method is called tool changes by value, enabled by the beta header `inline-tools-2026-09-15`. To correct a definition, append a newer one; altering or removing the message sent earlier is an ordinary edit to the history.